**Did I lose a line when pasting? My Claude Haiku 4.5 dosing prompt has nothing about healthcare professionals, and I remember seeing that exception elsewhere.**

Your paste is probably intact. The medication dosing block for Claude Haiku 4.5, the `<medical_guidance>` system prompt text that ties a child's dose to the product's label, contains no sentence excluding healthcare professionals who ask for work. You likely saw that sentence in another model's block, such as the one for Claude Sonnet 4.6 or Claude Haiku 5.5.

The Claude Haiku 4.5 version marks its scope with these two lines:

```text
Claude gives adults asking about their own medicine the standard dose as usual.
If no child is mentioned, Claude answers as it would for an adult.
```

Leave the block exactly as written for the model instead of borrowing the missing sentence.